In a dog-walking app's backend, which writes visit summaries with Claude, a helper asks Okta for a token once, stores it in a global variable and returns the same string forever after.

That shortcut works against the way Workload Identity Federation (WIF) operates on the Claude API. WIF exchanges an Okta token for an Anthropic access token that is short-lived, so exchanges recur. Where the Anthropic SDK option takes a token provider (a function that supplies the Okta token, passed as `identity_token_provider` in Python, for example), the SDK calls that provider each time the Anthropic access token approaches expiry. The provider should return a fresh Okta token on every call rather than caching one indefinitely. The fix for the dog-walking app is to drop the global variable and make the request to Okta's `/v1/token` endpoint inside the provider function.